"What do we actually get?" a procurement analyst at a retailer asks while drafting a one-page summary of an AI security tool for her finance committee. She needs the components spelled out, with a line on what each one is for.

CrowdStrike Charlotte AI, the agentic security analyst that CrowdStrike offers across its Falcon platform, combines three things:

- **Turnkey CrowdStrike agents**, which come ready-made from CrowdStrike.
- **AgentWorks**, for custom agent development, when a team wants to build its own agents.
- **Agentic SOAR**, for cross-platform orchestration and natural language interactivity.

Her summary can therefore say that Charlotte AI covers prebuilt agents, a way to create custom ones, and a layer that coordinates work across platforms and accepts natural language.